When the request that your connector's authorization server makes to `auth.claude.com` to identify a person goes wrong, and the cause isn't `access_denied`, the first move is to offer a retry. Hold on to Claude's authorization request while the person tries again. In this beta flow for signing up with Claude from a connector, a failure that continues ends with a redirect to Claude's `redirect_uri`, using Claude's `state` and the parameter `error=server_error`.